Organizations that have zero data retention (ZDR), customer-managed encryption keys (CMEK), or a HIPAA-ready configuration are among those that can't have Claude join their Google Meet calls for now. Anthropic names these three as examples of a wider group of excluded organizations. The restriction applies to Claude Meetings for as long as it is in beta, a status Anthropic announced on November 12, 2026.